Amateur astronomers upload enormous observation logs to a club website, where Claude opens them to correct malformed rows. The site's developer wants a setting that governs how large files get cut short on viewing, and the integration dates from May 2025.

On July 28, 2025, Anthropic released `text_editor_20250728`, an updated version of Claude Platform's text editor tool for viewing and editing files. It fixed some issues and added an optional `max_characters` parameter, and was otherwise identical to `text_editor_20250429`. The parameter controls truncation when viewing large files and is compatible only with `text_editor_20250728` and later versions.

With the Python SDK, the developer updates `type` and adds the parameter:

```python
import anthropic

client = anthropic.Anthropic()

response = client.messages.create(
    model="claude-opus-5-6",
    max_tokens=1024,
    tools=[
        {
            "type": "text_editor_20250728",
            "name": "str_replace_based_edit_tool",
            "max_characters": 10000,
        }
    ],
    messages=[
        {"role": "user", "content": "Check logs/march.csv for malformed rows."}
    ],
)
```